A paid-ads specialist for a meal-planning app has one customer-style video that works fairly well. Last time he tried alternatives, he changed everything at once and couldn't tell which change mattered, and some ideas were too hard to film.

UGC Video Ads Skills - Automations.app, a Claude marketplace plugin for user-generated content (UGC) video ads, has a skill for this called `ugc-creative-variants`. Its listing says it designs controlled UGC ad variations for hooks, creative angles, proof, CTA (call to action), length or format "while preserving production feasibility and experimental clarity."

Those two conditions match his two problems. Production feasibility keeps the variations practical to make, and experimental clarity keeps the comparison readable. He could ask for variations on the hook, the opening that grabs attention. The plugin is instruction-only, so the skill designs the variants and doesn't generate the videos.